When a contract review turns up an issue that needs someone's approval, two things have to happen: the correct approver must be identified and the request must be written. Claude Cowork can do both, choosing the approver according to the escalation matrix stored in the team's practice profile and drafting the ask. The skill for this is `/escalation-flagger`, which comes with the Commercial Legal plugin.